An integration test at an ed-tech startup creates a Claude chat, immediately asks for the organization's event history, and fails because the new event is not there. The developer's workaround is a ten-minute sleep, and she also wonders how far back the history will reach later on.

The Compliance API Activity Feed (`GET /v1/compliance/activities`) makes an activity queryable within 1 minute of when it happens, so for a chat creation the test needs to allow only about that long. Two cases fall outside the 1-minute figure. Certain `ccr_session_deleted` activities take longer to show up, and Security posture activities can be slower too, so tests for those should not assume the same timing. As for history, the feed retains activities for 6 years.